The Similarweb plugin for Claude has six audience tools in its Claude marketplace tool list: get-websites-audience-interests-agg, get-websites-audience-overlap-agg, get-websites-deduplicated-audience, get-websites-demographics-agg, get-websites-traffic-by-demographics-agg and get-websites-geography-agg. Their names refer to interests, overlap, deduplicated audience, demographics, traffic by demographics and geography. Of the six, only get-websites-deduplicated-audience has a name without the "-agg" ending.